A fitness app's coaching service may move from SPIRE to a commercial workload identity product next year. Its developer worries that the fields naming who the caller is and whom the token is meant for will change shape, breaking access to the Claude API.

For Workload Identity Federation (WIF) with SPIFFE, those two claims don't depend on the vendor. The token presented to Anthropic is a JWT-SVID, a signed JSON Web Token carrying a SPIFFE identity. The JWT-SVID spec defines `sub` as the workload's SPIFFE ID. The SPIFFE Workload API requires the caller to supply `aud` when it fetches the token, and for the Claude API that value is `https://api.anthropic.com`. Both claims are therefore the same across SPIFFE implementations.

The claims to recheck after a move are `iss` and `iat`. Anthropic requires them, and the JWT-SVID spec mandates neither.